**Advanced file analysis is off on Claude Desktop 1.13576.0**

Claude for Government members still running Claude Desktop 1.13576.0 lost advanced file analysis in Chat, and it stays off for them until they update the app. That build was the only earlier version with the feature. The cause was a breaking change in release 2026.09.02.1, which set 1.14271.0 as the lowest Claude Desktop version on which the admin's choice has effect. Admins make that choice under Config > Product availability, with the setting named "Advanced file analysis in Chat".